**Q: I do a lot of quizzes and flashcard review. From what I understand, the Kuliko AI plugin gives Claude tools for quiz results and for flashcards that are due. Correct?**

Correct. The Kuliko AI plugin in the Claude marketplace lists `get_quiz_results` for quiz results and `get_flashcard_due_counts` for counts of due flashcards. Three more tools deal with quizzes: `get_quiz_questions`, `get_quiz_status` and `list_quiz_attempts`. In total that is four quiz tools and one flashcard review tool. The plugin also includes `get_subscription`. Kuliko describes its product as one that uses spaced repetition and active recall as study methods and that tracks a learner's progress.